# Decision Guide: Which MCP Group Handles Your Organization Question?

Several Model Context Protocol (MCP) community groups work near the question of how things are organized and found. The cases below show what belongs to the MCP Progressive Disclosure Working Group (WG) and what belongs elsewhere. "Primitives" means MCP Tools, Resources, Prompts and Tasks.

**Your list of primitives is too long.** This belongs to the Progressive Disclosure WG when the symptom is one of three: the list overwhelms an LLM's context and the model becomes confused or selects poorly, the list consumes so many tokens that cost and latency climb, or the primitives are hard to manage and maintain for lack of organizational tools.

**You want clients to see different primitives according to privilege level.** Organization for security is recognized as an important problem, but it lies beyond the mandate of the Progressive Disclosure WG.

**You want to organize or discover whole MCP servers.** The Progressive Disclosure WG does not cover this. Server discovery and registry schema decisions belong to the Registry WG, and the Skills Over MCP WG contributes the skill-distribution requirements.

**You want to filter or select primitives by their annotations.** The Tool Annotations IG is the related group. Annotation-based filtering and selection intersects with how primitives are organized and surfaced, so the topic touches both groups.

**Your question concerns skill discovery.** The Skills Over MCP WG maintains the published Skills extension. Skill discovery and progressive disclosure overlap with grouping, which makes that WG the second group related to the Progressive Disclosure WG.